`browser_toolset_20260801` and `computer_toolset_20260801` each add a fixed overhead to a Claude request when declared with their default members: about 6,600 input tokens for the browser use toolset and about 4,500 for the computer use toolset. Each figure covers the definitions of the member tools plus the tool use system prompt, the special prompt that the API includes automatically when tools are provided. Both browser use and computer use follow Claude's standard tool use pricing.